An energy consultant uses the Claude API to ask about a very dense chart of regional power generation, crowded with lines and labels. He wants more dependable answers and has considered redrawing the chart as several simpler ones.

A change to the prompt is worth trying first. For very complicated charts and graphs, the Claude Cookbook recipe published March 3, 2024, whose code uses `claude-sonnet-5-5`, suggests asking Claude to "First describe every data point you see in the document". It says this elicits improvements similar to traditional chain-of-thought prompting, in which a model works through intermediate steps before answering. In Python, with the chart's PDF encoded in `base64_string`:

```python
content = [
    {"type": "document",
     "source": {"type": "base64", "media_type": "application/pdf", "data": base64_string}},
    {"type": "text",
     "text": "First describe every data point you see in the document. "
             "Then tell me which region grew fastest."},
]
```